**Reading Guide: Results and Forecasts in Anthropic's Decagon Case Study**

Anthropic's case study of Decagon, a customer support platform that builds AI agents with Claude, contains both reported outcomes and statements about the future. The two kinds of claim are separated here.

**Reported outcomes**

At the top of the case study are two figures: 98% positive developer feedback on AI comments, and a 70% reduction in over-inferencing rates. It also reports that Decagon sees higher customer satisfaction because Claude can follow complex instructions and policies exactly. A further result concerns Decagon's internal operations: the volume of its own customer support went down, leaving more time and resources for growing the business.

**Decagon's vision for the product**

Past basic support, the company envisions agents with four additional roles: guiding customers to success proactively, educating prospects, handling sales qualification, and accelerating onboarding. CTO Ashwin Sreenivas tied this to what Decagon learns about each client. Once it understands how an organization wants to interface with its customers, he said, it can help scale that approach across every touchpoint.

**Sreenivas's forecast for three groups**

- *Consumers* will all have access to hyper-personalized, on-demand support, whatever the hour.
- *Businesses* "can finally give all customers a white-glove experience without breaking the bank."
- *Human support agents* can shift from repetitive questions to relationship building and to solving complex problems that require empathy and nuanced understanding.

The product roles and the three-group outlook are Decagon's and Sreenivas's expectations, and the case study presents them as looking ahead.